Two developers at a company that makes brewery production software want its agents to run on the company's own servers. One is starting from nothing. The other just joined a team that says it has been approved already.

What they are after is self-hosted Claude Managed Agents, where the organization runs the Claude Managed Agents server itself. It includes dynamic workflows, a beta feature in which an agent writes a script that starts many agents and combines their results.

Access has to be requested, and the route depends on the starting point. The first developer contacts the company's Anthropic account team to ask for it. The second, as a member of a Claude Console organization that already has access, signs in to the Claude Console at https://platform.claude.com and switches to that organization.